A contractor hired by a music school must deliver a Windows lesson app with live video and has never touched Zoom's developer tools. She asks what to tackle first.

The partner-built Zoom plugin's `video-sdk/windows` skill gives newcomers to the Zoom Video SDK for Windows an order, numbered from 0:

0. Read the overview, `windows.md`.
1. Learn the architecture pattern (Singleton → Delegate → Subscribe).
2. Fix build errors: SDK header dependencies and the required include order.
3. Implement JWT authentication and session join.
4. Fix callback issues with the Windows message loop, a step marked critical.
5. Implement video, choosing between the SDK-rendered Canvas API and the Raw Data Pipe.
6. Troubleshoot with the diagnostic checklist and error code tables.

The pattern comes early because, the skill says, understanding it lets a developer implement any feature.